The donate button on a charity's website was drawn once, at rest. Kwame, a volunteer developer, now has to decide how it looks while a payment is processing and when the payment fails, and nobody has told him.

"Show all states" is the principle that covers this in the `design-handoff` skill, which belongs to the design plugin of Anthropic's anthropics/knowledge-work-plugins repository and has Claude generate developer handoff specs from a design. The principle names seven states to specify: default, hover, active, disabled, loading, error and empty.

The drawing Kwame received shows only the default. Processing corresponds to loading, and a failed payment to error. In the skill's output template, a States and Interactions table records each element, state and behavior; one placeholder row pairs a CTA button's Loading state with "Spinner, disabled".